### Staffing Safety Case review as a platform

*Planning headcount. Does our team review every customer's Safety Cases once we offer EFS on Claude?*

Only some of them. Under Enterprise Frontier Safeguards (EFS), the reviewer is whoever holds the customer's bucket. Where your platform holds it, your team reviews that customer's Safety Cases, following the standard Review Safety Cases process. Where the customer holds their own bucket, the customer reviews their own Safety Cases, and your platform can't respond to those.

Size the review work around the customers whose buckets you hold. Leave some capacity for questions from the rest, because you're still your customers' contact for Safety Cases.